The customer service director at a furniture retailer hands her developer a wish list: let agents browse the site alongside shoppers, add a chatbot, connect the phones, post alerts to team chat, and check a shopper's device and connection before a call begins. The developer has to work out where each item belongs.

In the partner-built Zoom plugin for Claude (Anthropic's knowledge-work-plugins repository), the `zoom-general` skill maps Zoom product areas to skills:

| Need | Skill |
|---|---|
| Collaborative browsing for support | `zoom-cobrowse-sdk` |
| Contact Center apps and channel integrations | `contact-center` |
| Virtual Agent web/mobile chatbot experiences | `virtual-agent` |
| Zoom Phone integrations (Smart Embed, Phone API, webhooks, URI flows) | `phone` |
| Team Chat apps and integrations | `zoom-team-chat` |
| Browser/device/network preflight diagnostics before join | `probe-sdk` |

The device check on her list is the last row, `probe-sdk`, which covers diagnostics run before joining.